Two beta flags are easy to mix up when setting up context editing for the Claude API in C#. `compact-2026-01-12` is the flag for `BetaCompact20260112Edit` and is the wrong choice here. Context editing in the Anthropic C# SDK needs `Betas = ["context-management-2025-06-27"]` on the `client.Beta.Messages.*` path. The edit accepts three settings, and any of them may be left out: `Trigger = new BetaInputTokensTrigger(30000)`, `Keep = new BetaToolUsesKeep(3)` and `ClearAtLeast = new BetaInputTokensClearAtLeast(5000)`. With all three omitted, the configuration reads:

```csharp
ContextManagement = new BetaContextManagementConfig
{
    Edits = [new BetaClearToolUses20250919Edit { }]
}
```